Anthropic's discernment-nudge skill (in the anthropics/skills GitHub repository) gives one example for each of the three types of follow-up prompt Claude can append to an answer. For a fact or figure: "How do these CPL estimates compare to benchmarks in my specific vertical?" For a reasoning step: "Walk me through why you prioritized webinars over content — what assumptions does that rest on?" For missing context: "I didn't mention my state — does the security-deposit rule change by jurisdiction?"